# Decision Guide: Flag File or Configuration File for a Claude Code Hook

The hook-development skill in plugin-dev, part of Anthropic's claude-plugins-official repository, offers two patterns in which a file in the project governs what a Claude Code hook script does. They differ in how much control the file carries.

| | Pattern 9: Temporarily Active Hooks | Pattern 10: Configuration-Driven Hooks |
|---|---|---|
| Control file in the example | `.enable-security-scan` | `$CLAUDE_PROJECT_DIR/.claude/my-plugin.local.json` |
| What the script looks at | Whether the file exists | The JSON settings inside the file |
| Kind of control | On or off | Values that shape the hook's behavior |

**Choose the flag file when the question is whether the hook runs at all.** A flag file is a marker that explicitly enables the hook. The script checks for it and stops at once with `exit 0` if it is absent. The plugin-dev reference suggests this approach for:

- debugging hooks that are only temporary
- feature flags during development
- validation specific to one project that people opt into
- performance-intensive checks to be run only when needed

Running `touch .enable-security-scan` turns the example hook on, and `rm .enable-security-scan` turns it off. One warning applies: according to the reference, Claude Code must be restarted after a flag file is created or removed for hooks to recognize the change.

**Choose the configuration file when the question is how the hook behaves.** Here the script reads settings from JSON and acts on them. The reference recommends this pattern for:

- hook behavior that users can configure
- settings that vary per project
- rules specific to a team
- dynamic validation criteria